**Default reach from the Claude's connectors tab**

The **Claude's connectors** tab in Claude Tag settings treats a service's first credential differently from later ones. The first credential added there for a service goes live in every Slack workspace and channel the moment it is saved. When the service, or a custom connector's host, already appears on the tab, a newly added credential begins switched off everywhere and stays that way until the admin chooses where it applies.